How can an application confirm in advance that a given model lets Claude's scripts call developer tools? Seeing the code execution tool version accepted is not proof: `code_execution_20260120` and its successors are accepted by Claude Haiku 4.5, a model on which programmatic tool calling is unsupported. The check to use on the Claude API is a Models API lookup made before sending the request. The value that answers the question is `capabilities.code_execution.supported`.